Market Size & TAM (total addressable market), Competitive Analysis and Industry Trends are grouped under Industry Overview & Competitive Landscape. Historical Performance and Financial Projections fall under Financial Analysis & Performance. Business Description & History, Management & Ownership, Products & Technology, and Customers & Go-to-Market make up Company Overview. These subheadings come from the table of contents in the Equity Research Initiation Report Template, shipped with the initiating-coverage skill in Anthropic's anthropics/financial-services repository.